`read:org_audit`, the audit scope for Enterprise Admin API keys, is restricted in who can issue it and where it applies. Only the primary owner can create a key with this scope. An organization owner can select only Compliance API scopes and needs to ask the primary owner for anything else. A new key with `read:org_audit` reaches only the organization it is created in.